**We have services in Java, C#, TypeScript and Python. Which class or interface do I hook into for Claude's memory tool in each?**

All four of those Anthropic SDKs have a memory helper that takes care of the tool interface and the tool-use loop:

- **Python:** subclass `BetaAbstractMemoryTool`.
- **C#:** subclass `BetaAbstractMemoryTool` as well.
- **TypeScript:** use `betaMemoryTool`.
- **Java:** implement `BetaMemoryToolHandler`.

You supply the storage behind the helper, which might be files on disk, a database, cloud storage or encrypted files. The helpers sit in each SDK's beta namespace, although the memory tool needs no beta header. Whichever backend you choose, operations must stay restricted to the `/memories` directory, the path prefix that your handler maps onto real storage.